**Five checks before a role opens**

"If someone learns the role's ARN, can they use it?" A theme park's developer hears this about the bucket for a Claude-based ride-wait assistant.

The bucket is customer-held Amazon S3 storage for Enterprise Frontier Safeguards (EFS) on Claude Platform. A caller assuming its transcripts or review role has to pass every condition:

1. It is a role in AWS account `804820989669` with no path.
2. It belongs to Anthropic's AWS organization, checked through `aws:PrincipalOrgID`.
3. Its name matches `anthropic-storage-broker-*` for transcripts or `anthropic-review-broker-*` for review.
4. It presents one of that role's listed source identities, the labels naming a session's job.
5. It sends the right external ID.

That ID is `anthropic-efs:${OrganizationId}:${UserProfileId}`. When the stack has no user profile ID, the shorter `anthropic-efs:${OrganizationId}` applies.